**Briefing: how Managed Agents on Amazon Bedrock identifies the writer of a memory version**

In the beta Managed Agents API on Amazon Bedrock, the type `BetaManagedAgentsBedrockMemoryActor` answers a single question: who wrote a given memory version. It is a union type, meaning that a value takes one of several alternative shapes. The API reference defines it this way:

```
BetaManagedAgentsBedrockMemoryActor = BetaManagedAgentsBedrockSessionActor or BetaManagedAgentsPersonActor or BetaManagedAgentsRoleActor or 2 more
```

Three members are named in that definition, and two further types complete the union, for five alternatives in total.

*Writes through a memory tool.* When a memory version comes from a memory tool, its writer is a `session_actor`.

*Writes through the API.* When the version is written through the API instead, the writer is the caller. That actor has the same fields that `created_by` has on a memory store, so the description of an API writer matches the one already used on the store.

*Unfamiliar values.* The reference gives developers one explicit instruction for reading an actor: "Treat a `type` you don't know as an unknown writer." Code that examines the `type` value should therefore handle the values it recognizes and include a fallback case. In that fallback, the version is attributed to an unknown writer and not assigned to a session or to a known caller by guesswork.